Every few minutes, a scheduled job at an accounting firm wakes up and logs what has happened in an agent's invoice-reconciliation run. It has no open connection to the session, and its author has started writing code to fetch the history one page at a time.

That paging code is unnecessary. For Claude Managed Agents (beta), the Anthropic Go SDK offers `client.Beta.Sessions.Events.ListAutoPaging`, which polls a session's events and returns an iterator that paginates automatically. `iter.Next()` advances the loop, and `iter.Current()` returns the event, which has a `Type` and an `ID`. Once the loop ends, `iter.Err()` has to be checked for an error.

```go
iter := client.Beta.Sessions.Events.ListAutoPaging(ctx, session.ID, anthropic.BetaSessionEventListParams{})
for iter.Next() {
    event := iter.Current()
    fmt.Printf("%s: %s\n", event.Type, event.ID)
}
if err := iter.Err(); err != nil {
    panic(err)
}
```